**Q: If Claude Sonnet 5.6 won't take a thinking budget, what knob do I have for deeper or lighter reasoning? I'm on the Java SDK.**

Use effort. On Claude Opus 5.6, Claude Sonnet 5.6 and Claude Opus 5.5, where thinking is always on, effort is the setting that controls how deeply the model thinks. In Java it is set through `OutputConfig` on the `MessageCreateParams` builder:

```java
import com.anthropic.models.messages.OutputConfig;

.outputConfig(OutputConfig.builder()
    .effort(OutputConfig.Effort.HIGH)
    .build())
```

When you set nothing, these three models run at `medium`. Claude Opus 5 has a different default, `high`. If you migrate from Opus 5 to one of them and want to stay at `high`, set it explicitly as above.